Whose access is in play when Claude answers in Slack depends on where the request is made. A one-to-one DM runs on the requester's claude.ai account, except that a person with no connected account is served by Claude Tag's accounts for a limited time. A channel or group DM runs on service accounts belonging to Claude Tag. There, a member may also allow their personal connectors to be used for their own request, in which case the record carries that member's name.